**Does the cookbooks issue-review command ship with sample replies? Which kinds?**

It includes three. The `review-issue` command in Anthropic's claude-cookbooks GitHub repository, stored at `.claude/commands/review-issue.md`, has Claude review an issue and draft a response, and it ends with an Example Responses part holding these templates:

- **Bug Report Response**, which confirms a broken link and invites a pull request (PR) with signed commits.
- **Question Response**, built around a sample question about the `cache_control` parameter, with links to documentation and Discord.
- **Proposal Decline Response**, which turns down a cookbook proposal and gives questions for reframing it.

Each template opens by greeting the issue's author with the placeholder `@username`.